"I pulled eight quarters of sales, so why does my growth chart only have four bars?" a junior analyst asks while checking a draft. Four is the expected number in the report template of S&P Global's earnings-preview-beta skill. Year-over-year (y/y) growth compares a quarter with the same quarter a year earlier, so a bar belongs on the chart only when both the current quarter and the year-ago quarter exist in `financials.csv`. Eight quarters of raw data typically yield 4 bars, not 8, and labels for quarters without y/y data should not be passed at all. Positive quarters are green, negative quarters red, and the chart has no legend because it is self-explanatory.

```js
createRevGrowthChart('chart-rev-growth',
  ['Q1 FY25','Q2 FY25','Q3 FY25','Q4 FY25'],
  [6.0, 4.8, 3.1, 2.7]
);
```